Ticket Tailor's plugin in the Claude marketplace names discounts as one of the things it manages, and its tool list has five entries for them:

```
discount_create
discount_update
discount_delete
discount_by_id_get
discounts_get
```

Going by the names, the first three create, update and delete a discount, `discount_by_id_get` gets one by its ID, and the plural `discounts_get` gets discounts.